**Q: Credential precedence for the Claude in Amazon Bedrock SDK client: constructor arguments, bearer token variable, AWS keys. Which wins?**

The order on the `bedrock-mantle` endpoint is:

1. Whatever credentials you pass when you create the client.
2. The `AWS_BEARER_TOKEN_BEDROCK` environment variable, which holds a bearer token (an Amazon Bedrock API key).
3. The client's AWS credential chain, which includes the `AWS_ACCESS_KEY_ID`, `AWS_SECRET_ACCESS_KEY` and `AWS_SESSION_TOKEN` environment variables.

Suppose a shell has both a bearer token left over from an experiment and fresh temporary AWS keys. With nothing passed in code, the client picks the bearer token. To fall through to the credential chain, unset `AWS_BEARER_TOKEN_BEDROCK`.